How much explanation an entry receives depends on its result. Confidently privileged entries (✅) need just one line of reasoning. Flagged entries (✅ + ⚠️) keep their designation and state the question for the attorney along with evidence on both sides. Entries assessed as not privileged (❌) also get a single line, yet remain designated until the attorney acts. Every item is labeled with its entry and Bates numbers. This entry-by-entry pass is Step 2 of the privilege-log-review skill, from the litigation-legal plugin in Anthropic's claude-for-legal repository.